A video-production tool has Claude start rendering jobs that take a while to finish. The developer wants to report a job as still in progress, and wonders whether unfinished calls cause Anthropic to store anything extra.

Async tools on the Claude API cover this pattern: `/v1/messages` requests that use the wait tool or tool results with `status: "running"`. They are eligible for zero data retention (ZDR, Legacy and EFS) but not for HIPAA readiness.

Storage depends on whether a message thread, requested with `thread`, is involved. With no thread, async tools add no storage of their own. On a thread, the thread's retention governs the entire conversation, including calls that are still running, and threads are not ZDR eligible. Leaving `thread` out of the rendering requests keeps the async calls within ZDR eligibility.